**Q: I've built retrieval pipelines before and like controlling them. Can I force RAG on for a small Claude project, or off for a large one?**

No, you don't choose the mode yourself. In Claude projects, activation of retrieval augmented generation (RAG) is handled automatically, based on the size of your project knowledge.

When possible, a project uses in-context processing, meaning its content is loaded into the context window, for optimal performance. RAG takes over when the knowledge approaches or exceeds the context window limit, and Claude then uses a project knowledge search tool to retrieve the relevant information. If the knowledge later falls below the threshold, Claude can convert the project back automatically. RAG for projects is available on paid plans: Pro, Max, Ultra, Team, and Enterprise.